After changing a colleague's spending cap, Jonas wants his dashboard to confirm what was saved instead of echoing the values typed into the form.

The response from Set Spend Limit (`POST /v1/organizations/spend_limits`, a beta Claude API method) gives him that. It returns a `BetaSpendLimit` object, a configured cap on metered spend for one scope and period, marked `"type": "spend_limit"`. An example 200 response looks like this:

```json
{
  "id": "id",
  "amount": "50000",
  "auto_raise": {
    "expires_at": "2019-12-27T18:11:19.117Z",
    "reverts_to": {
      "amount": "50000",
      "type": "amount"
    },
    "spend_limit_increase_request_id": "spend_limit_increase_request_id"
  },
  "created_at": "2019-12-27T18:11:19.117Z",
  "currency": "USD",
  "is_enabled": true,
  "period": "daily",
  "scope": {
    "type": "user",
    "user_id": "user_01WxYzAbCdEfGhJkMnPqRsTu"
  },
  "type": "spend_limit",
  "updated_at": "2019-12-27T18:11:19.117Z"
}
```

Jonas displays `amount`, `currency`, `period` and `scope`, showing `"50000"` in USD as $500.00 because the amount is in cents.